A deploy for a recipe-scaling agent at a meal-kit company stops with `no matches for kind "SandboxTemplate"`. The failing command is `helm upgrade` on the sandbox chart of self-hosted Claude Managed Agents, and the cause is that GKE removed the Agent Sandbox `v1alpha1` API before this environment was switched to `v1beta1`.

The way out is to reinstall the chart, but only once the cluster no longer lists `v1alpha1`. The move's requirements apply too: a server on the latest release, that release's archive with its images pushed, Helm 3 or Helm 4.1.1 or later, cluster administrator rights, and automated sync such as Argo CD's turned off until its source matches the changes. Rehearse on a staging cluster if possible.

Helm's history is erased, while sandboxes, volumes, and network policies are kept. No session gets a sandbox until the reinstall finishes.